A garden-design service emails homeowners once Claude Managed Agents has worked on their planting layout. The first version of the email template tried to pull session details straight out of the notification that Anthropic posted, and every field came up empty.

Nothing is broken. Managed Agents webhook payloads are thin by design: they contain the event type and resource IDs, and none of the resource's state. The notification signals that something changed, and the handler then fetches the resource to read its current state.

With the Python SDK, once `client.beta.webhooks.unwrap()` has verified the delivery and returned `event`, the handler for `session.status_idled` uses the session ID from the payload:

```python
data = event.data
match data.type:
    case "session.status_idled":
        session = client.beta.sessions.retrieve(data.session_id)
        notify_user(session)
```

Here `notify_user` is the service's own function, and it builds the homeowner's email from the retrieved `session` object.